**Q: We run Claude for M365 on Bedrock with MCP servers that clearly work, yet the telemetry reports zero of them. Bug?**

That is expected. On the `agent.query` span (one per user turn), `mcp.configured_count` counts the MCP (Model Context Protocol) servers that were connected or had failed at the moment the add-in finished loading the connectors of the user's Claude account. The count includes servers from your deployment's configuration. `mcp.connected_count` and `mcp.failed_count` split that total into connected and failed servers.

On a third-party platform connection, including one managed from the Enterprise Admin Console, the add-in does not load a Claude account's connectors. The counts in your OpenTelemetry collector therefore read 0 even while your configured servers are connected.